# Troubleshooting: authentication and API errors from programs behind the self-hosted Agent Proxy

This entry covers Claude Code sessions whose requests pass through the self-hosted Agent Proxy, and programs in those sessions that make their own API calls.

**403, `Access restricted by network policy. Contact IT Administrator.`** One cause is a program that calls the Claude API with a key belonging to another organization. API keys from other organizations have to be allowed through the Agent Proxy before such a call succeeds.

**400, starting with `Requests sent from a sandbox with restricted network access`.** One cause is a program that calls the Claude API with its own API key and uses web fetch, URL sources, or MCP servers. The remedy for the 403 doesn't carry over, because allowing the key's organization doesn't allow these features. Run the program outside the session.

**Repeated `agent_proxy_forward_complete` log lines whose `http_status` is 401.** Look at your bundles, which hold the credentials and allowed domains that apply to sessions. One cause is a bundle credential for `api.anthropic.com`. Another is that host appearing in a bundle's allowed domains when the runner, which runs the sessions, registers directly rather than through the proxy. Take `api.anthropic.com` out of both the credentials and the allowed domains of your bundles.

**Repeated 401s from a host whose credential uses OAuth 2.0 client credentials.** Two checks apply. Confirm that the proxy's machine reaches the token URL directly, and confirm that the client secret is current.

The first three symptoms are described by one known cause each, so an error that persists after the fix may have a different origin.